**Vaults only take static tokens, right?**

*Every Managed Agents example I've seen uses `static_bearer`. One service I need requires OAuth with refresh, so I figured vaults were out.*

Vaults handle that case too. Credentials stored in a Managed Agents vault (the per-user container for tokens) come in two shapes. One is a static bearer token, such as a GitHub PAT for the GitHub Copilot MCP server. The other is a full OAuth flow with refresh, meant for services that require it. Both go through the same `auth=` parameter of `client.beta.vaults.credentials.create` in the Python SDK. The static form looks like this:

```python
auth={
    "type": "static_bearer",
    "mcp_server_url": "https://api.githubcopilot.com/mcp/",
    "token": GH_TOKEN,
}
```